**What if the checker cannot tell whether a finding is true?**

A checking agent may inspect the files and still lack enough evidence either way. Anthropic's Python orchestration mode example, which runs parallel subagents on the Claude API, settles that case in advance: the checker is instructed to mark the finding refuted. It is also instructed to rebuild each claim from the source with its own bash commands, so repeating the first agent's reasoning is not enough. A summary beginning `refuted:` can therefore reflect doubt as well as contradicting evidence. These agents are the verifier subagents, and their instructions come from `verify_prompt_for(subtask, result)`.